**Where does `sshHostSandboxUnavailable` go: the device management profile or somewhere else?**

That depends on what delivers your Claude Desktop configuration. The key controls whether Code sessions over SSH are refused (`refuse`) or only warned (`warn`) when your policy's sandbox can't start on the host.

* **A bootstrap server or the Enterprise Admin Console delivers the configuration:** set the key there. Claude Desktop drops the value from a device management profile in this case.
* **Any other setup:** add the key to a profile that holds your whole configuration. A profile that sets this key replaces the local configuration, so a profile containing only this key isn't enough.

If this is the first profile on a device, check its other effects too, because a device's first profile also changes other behaviors.